Developers who want a new Claude Agent SDK application scaffolded for them, in Python or in TypeScript, can run a single slash command that creates the project and sets it up. A project name may follow the command but is not required. That command is `/new-sdk-app`, provided by the Agent SDK Development plugin (agent-sdk-dev) in the GitHub repository anthropics/claude-plugins-official.

```bash
/new-sdk-app customer-support-agent
```